An RS256 signature alone does not get an identity provider's token through a Workload Identity Federation exchange on Claude Platform. RS256 is on the accepted list, along with RS384, RS512, PS256, PS384, PS512, ES256, ES384 and ES512, while `none` and the HMAC options (`HS256`, `HS384`, `HS512`) are refused. The token must additionally identify its signing key in the header, and that identifier must correspond to an entry in the issuer's JSON Web Key Set (JWKS). The header field for this is `kid`, and omitting it causes rejection.